Checking legal citations against a canonical database is one job that Claude users can do through a Free Law Project plugin, which both extracts the citations and verifies them. The same plugin covers case law searches in federal and state courts in the U.S., retrieval of full case metadata, and alerts for docket updates or new opinions. Its name in the Claude marketplace, whose listing describes these functions, is CourtListener.